**GovCloud and China IAM roles with Claude Tag**

If an IAM role sits in the AWS GovCloud (US) partition or the AWS China partition, Claude Tag has no way to connect it as a cloud role. Before starting setup, confirm that the account where the IAM identity provider and role will be created is in the standard AWS partition. A role there, with an ARN such as `arn:aws:iam::123456789012:role/ClaudeTag`, is the kind that Claude Tag's AWS role connection supports.